To decide what Claude can access in a Slack channel, how it behaves there, and what restrictions apply, you generally need to be an Owner in your Claude organization or, if the organization is on the Enterprise plan, hold the **Claude Tag Admin** permission. With either one, you make those changes, mostly workspace by workspace and channel by channel, on the Claude Tag admin page. It appears as **Organization settings > Claude Tag** and lives at `claude.ai/admin-settings/claude-tag`.